**What Claude Haiku 5.5 is for**

Claude Haiku 5.5 is Anthropic's model for work that arrives in large volumes and needs quick answers. Typical jobs are classification, routing, extraction, and subagent tasks. It was released on October 7, 2026, and the Claude API identifies it as `claude-haiku-5-5`.

The model accepts text and images and replies in text. Its context window holds 1M tokens. A response on the synchronous Messages API can run to 128K tokens.

Reasoning in Claude Haiku 5.5 takes the form of adaptive thinking: the model itself decides how much to think, and the developer steers that decision through the effort parameter. On the Claude API, effort defaults to `medium`. Earlier models offered a different mechanism called extended thinking, a manual mode based on `budget_tokens`. The two terms name different things, and the mode that Claude Haiku 5.5 supports is the adaptive one.

Two dates describe what the model knows. The reliable knowledge cutoff is the date through which a model's knowledge is most extensive and reliable, and for Claude Haiku 5.5 it is June 2026. Its training data cutoff is June 2026 as well. Among the other current models, Claude Fable 5.2 has the same June 2026 reliable knowledge cutoff, while Claude Opus 5.6 and Claude Sonnet 5.6 extend to October 2026.